A drone photography startup is about to retire a code repository and wants to know everywhere in Slack that Claude's access to it is attached. The access sits in a Claude Tag Bundle, a named set of connectors and repositories.

With the Claude Tag API (beta, Claude Enterprise organizations only), the developer lists the Bundle's targets, meaning its attachments to channels and workspaces. The Python SDK call takes the Bundle's `capp_` ID:

```python
import anthropic

client = anthropic.Anthropic()

targets = client.beta.organization.claude_tag.bundles.targets.list(
    "capp_011CZkZjLP1cWxj5EtMmdgbq"
)

for target in targets:
    print(f"{target.id}: {target.type}")
```

The list is paginated, and the `for` loop fetches further pages automatically, so no paging code is needed. The output isn't the whole story: targets don't show all of Claude's access. Attachments to the Slack defaults or to a rule covering many channels must be checked in claude.ai.